**Troubleshooting: a Managed Agents outcome has no completion time**

*Symptom.* A session created through the Claude API's beta Managed Agents endpoint `POST /v1/sessions` shows an entry in `outcome_evaluations` whose `completed_at` is null.

*Background.* An outcome is a goal that the agent works toward and a grader scores. The session keeps one entry in `outcome_evaluations` for every `define_outcome` event sent to it. Find the entry in question by its `outcome_id`, a server-generated ID beginning with `outc_`, or by its `description` of what the agent should produce.

*Check `result` first.* A null `completed_at` is expected in three states: `pending` (the agent has not begun work), `running` (it is producing or revising) and `evaluating` (the grader is scoring). The timestamp records when the outcome reached a terminal result, and the terminal values are `satisfied`, `max_iterations_reached`, `failed` and `interrupted`.

*Then read `iteration` and `explanation`.* The `iteration` number is the revision cycle that the outcome is on, counted from 0. The `explanation` is the grader's text from the most recent evaluation and may be null. After the intermediate verdict `needs_revision` it states what is missing. For `satisfied` it says why the criteria are met, and for `failed` it says why the outcome is unrecoverable.

*Finally, look at the session itself.* The session's `status` is a separate field with four values. `"running"` means that the agent is actively executing. `"idle"` means that it is waiting for input, which includes user messages and tool confirmations, and it is also the state in which sessions start. `"rescheduling"` follows a transient error and retries automatically. `"terminated"` marks a session that has ended through either an error or completion.